**Getting warehouse numbers without waiting for the analyst**

Priya manages merchandising for an online furniture shop. Whenever she needs last week's order counts, she posts in the team channel and waits for the one analyst who has a warehouse login. The data lives in Google BigQuery, and she would rather ask Claude in that same channel.

Claude Tag, which lets members mention `@Claude` in their channels, has a BigQuery connector for this. Once an admin adds it, Claude can run read-only queries against the company's BigQuery datasets in any channel where the connector is on. Claude signs in with its own credential, a GCP service-account key that the admin supplies, so nobody lends it a personal login. The analyst's account plays no part, and what Claude can read depends on the roles granted to that service account in Google Cloud.